Three steps take a Python workload from the SPIRE Agent socket to the identity token string that an Anthropic SDK token provider returns for Claude API access. It connects to the agent at the address in `SPIFFE_ENDPOINT_SOCKET`, requests a JWT-SVID for the audience `https://api.anthropic.com` (given as a set of strings), and reads the token from the result. In the py-spiffe library, those steps are `JwtSource()`, `fetch_svid` and `svid.token`.

```python
from spiffe import JwtSource

AUDIENCE = "https://api.anthropic.com"

jwt_source = JwtSource()
svid = jwt_source.fetch_svid(audience={AUDIENCE})
token = svid.token
```